**Since the server writes the summary, doesn't Claude's threshold compaction rule out zero data retention?**

No. Threshold compaction, the beta Claude API feature that summarizes older context at a token threshold, is eligible for zero data retention (ZDR). One condition applies: there are restrictions for Covered Models, so check those if your model is one of them. Although the summary is generated on the server, the compaction results are returned and round-tripped statelessly through the API response. In practice, the summary comes back to you in a `compaction` block, and you send it in again by appending the response to your messages on the next request.